Why would an engineer copy the verified Claude Enterprise MCP tunnel chart into a registry of their own? The step is needed when a deployment tool can select the chart by version only. The copy goes to a registry under the engineer's control, with immutable tags, and the deployment names the exact version. This applies to Argo CD releases earlier than 3.1, which use a source with a `chart` field.